**Where does Sealed Safety Data end up in the gap between attaching an EFS bucket and the change kicking in?**

Possibly in Anthropic-managed storage. An attach of a customer-owned bucket for Enterprise Frontier Safeguards (EFS, in beta) doesn't take effect right away, and until it does, Sealed Safety Data from a workspace that had no safety data bucket might go to Anthropic-managed storage.

Anthropic's servers don't all pick up the change at once, so the first new object under `slab/` or `safeguards-data/slab/` doesn't end the wait. Send only test requests with no sensitive data until 10 minutes after that first object arrives. If another workspace already sends data to the bucket, new objects prove nothing about this attach, so ask your Anthropic account team before sending real traffic.